**The circuit breaker counts rejected file frames (Inference hooks)**

The circuit breaker in Inference hooks (Claude Enterprise only) counts rejected file frames outside shadow mode, and when it trips, prompt checks stop too. A file frame is the request sent to the AI security server for an upload covered by a file check (beta). Rejecting one is a webhook failure, meaning Anthropic got no valid verdict, and an HTTP `413` is a failure like any other. With failure handling set to **Allow the request**, the file in a rejected frame proceeds uninspected.